`otlpContentCapture` is a managed setting that Claude Desktop v1.15962.0 (2026-06-25) added for third-party (3P) deployments. It let admins opt in to sending specific categories of unredacted content to their OTLP collector, the endpoint that receives the app's telemetry. The categories were user prompts, assistant responses, tool inputs, tool outputs, and raw API request/response bodies.